**A user replies after three minutes: what Claude's cache does with unmarked turns**

In a trip-planning chat, the app marked the user's second message for caching. Three minutes later the user writes again. The app removes that marker, places a new one on the final block of the newest message, and sends the request. Because less than 5 minutes have passed, the formerly marked blocks are read from the cache and their lifetime is renewed. Repeating this on every turn is incremental caching with explicit `cache_control` breakpoints, part of prompt caching in the Claude Messages API.